**Does Claude Mythos 5 cost more than Claude Fable 5, or come with a bigger context window?**

Neither. Claude Mythos 5 shares Claude Fable 5's specifications and pricing, which means a 1M-token context window, 128K-token max output, and $10 input / $50 output per million tokens.

What sets it apart is purpose and access. Anthropic offers Mythos 5 separately, for defensive cybersecurity workflows, and only organizations verified through Anthropic's verification programs can use it. The Cyber Verification Program is one such program. Unless your organization has been verified through one of them, Mythos 5 is not available to you.